Writing a runbook for a marathon-timing company, an engineer types "credential cancelled: all access ends instantly" and then wonders whether that is true for the link between Claude and the race-results servers.

The line needs splitting in two. On an MCP tunnel in Claude Enterprise, revoking a connect token (the token a cluster or host connects with) has two effects:

- **New connections:** the revoked token can't open any.
- **Connections already open:** these end within about 5 minutes, or within 1 hour during an outage of Anthropic's token check.

The runbook should have the team continue the leak response right after the Owner selects **Revoke**, without waiting for open connections to end. It should warn that each cluster or host using the revoked token disconnects until it gets a new one. If the revoke fails twice, the runbook switches to the procedure for a compromised MCP tunnel.